A routing layer that maps each Claude model to an "off" setting for thinking has six Fable and Mythos entries to leave empty. For these models the Claude API offers no way to stop adaptive thinking, in which the model itself determines when to think and for how long. On the Fable side they are Claude Fable 5 (`claude-fable-5`), Claude Fable 5.1 (`claude-fable-5-1`) and Claude Fable 5.2 (`claude-fable-5-2`). On the Mythos side they are Claude Mythos 5 (`claude-mythos-5`), Claude Mythos 5.1 (`claude-mythos-5-1`) and Claude Mythos 5.2 (`claude-mythos-5-2`).